# Troubleshooting `Argument list too long` on a Claude Code self-hosted runner

**Applies to:** Linux runners in Claude Code self-hosted environments (public beta, Team and Enterprise plans) that start sessions through a wrapper script, the executable the runner launches in place of the Claude Code binary.

**Symptom.** The session fails at start, and the runner logs a line like this:

```text
Session <id> finished: failed — reason: child exited 126: /opt/wrapper.sh: line 9: /usr/local/bin/claude: Argument list too long
```

**Cause.** The wrapper joined the prompt sent by Anthropic's control plane and its own text into one `--append-system-prompt` argument, and that argument reached 128 KB. Linux caps any single argument at 32 memory pages, which is 128 KB with the usual 4 KB pages. Checking `getconf ARG_MAX` can mislead you here. That figure, often 2 MB, is a separate limit covering all arguments and the environment together.

**Fix on v2.1.283 or later.** Stop merging the two prompts. Leave the control plane's prompt file flags in `"$@"` and pass only your own text:

```bash
exec "$CLAUDE_RUNNER_CLAUDE_BIN" "$@" --append-system-prompt "$(cat /opt/team-instructions.md)"
```

Claude Code uses both, with the control plane's prompt first and your text after it. Your text is still one argument, so if it reaches 128 KB by itself on Linux, move it to the runner image's `CLAUDE.md`.

**On older versions, that command does not work:**

- On v2.1.281 or v2.1.282, it exits with `Cannot use both --append-system-prompt and --append-system-prompt-file`.
- On earlier versions, your text replaces the control plane's prompt and no error appears.

For either group, update to v2.1.283 or later before using the command, or put your text in the runner image's `CLAUDE.md`.